The launch-your-agent skill picks a model for a Claude Managed Agents agent by first listing what is available through `GET /v1/models`:

```bash
curl -sS "$BASE/models" "${H[@]:0:4}" | jq -r '.data[].id'
```

Here `BASE` is `https://api.anthropic.com/v1` and `H` is the array of request headers. The skill tells Claude to default to the newest Opus-class model. Sonnet-class is the choice when speed or run cost matters more for the use case, for example with high-frequency runs, latency-sensitive paths, or a founder who asks for something cheaper or faster.